**Each role in the EFS bucket stack has its own external ID, right? I only found one value.**

One value is correct. In a single Enterprise Frontier Safeguards (EFS) stack for a customer-held Amazon S3 bucket, the ingest, read, maintenance, media-erasure and verify roles all check the same `sts:ExternalId`, built from the CloudFormation parameters:

```yaml
sts:ExternalId: {"Fn::If": [HasUserProfileId, {"Fn::Sub": "anthropic-efs:${OrganizationId}:${UserProfileId}"}, {"Fn::Sub": "anthropic-efs:${OrganizationId}"}]}
```

When `UserProfileId` is set, the value is `anthropic-efs:<OrganizationId>:<UserProfileId>`, and the roles accept only calls that Anthropic makes for that customer. When it is empty, the value shortens to `anthropic-efs:<OrganizationId>`. The roles then accept calls made for the whole organization, which can include that company's other customers, so a bucket for one customer should not be deployed without the ID.